**Server-side fallback, SDK middleware and your own retry**

Server-side fallback is the server route for retrying a refused Claude Sonnet 5.6 request on another model, and it is in beta on the platforms that support it. The client route has two forms: the SDK middleware and retry code that you write. Model choice is restricted in two cases. When you name your own fallback models, or redeem a fallback credit on your own retry, the permitted IDs are `claude-sonnet-5-5` and `claude-sonnet-5`.